**What `allow_package_managers: true` is for**

`allow_package_managers: true` is the setting that covers package installation when a Claude Managed Agents environment uses `limited` networking. Limited networking allows only what a job needs, so each need is switched on deliberately, and installing packages is one such need.

```yaml
allow_package_managers: true
```

Include the line when the agent's job installs packages in its sandbox. A job that never installs anything has no reason to set it.